A moving-company quote app has two engineers who take turns with organization admin work, and they are writing a shared "when you're done" checklist. One has several `ant` CLI profiles. The other has only the one created for admin sign-in.

An admin sign-in for the Claude Platform Admin API makes that profile the active one across shells, so the checklist needs two branches.

With another profile available, switch back to the one that was active beforehand, marked with an asterisk in the `ant profile list` output taken before sign-in. If that was `default`:

```bash
ant profile activate default
```

With no other profile, there is nothing to switch to, so this keeps the admin profile from staying active:

```bash
ant auth logout --all
```

That command revokes the tokens on the server and removes every profile and credential.